# Where the waiting goes: timing in Linked billing changes

A setting saved in the Claude Console can take a few minutes to reach `auth.claude.com`. For an OAuth app with Linked billing, the beta Claude API feature that bills usage to customers' own Claude organizations, three procedures run into that delay.

**Adding refresh tokens.** You turn on **Offline access** on the **Permissions** tab, have a linked customer approve again with `billing:attribution offline_access`, and replace the stored connection ID with the one that the code exchange returns. A pushed authorization request sent within minutes of the scope change is refused with `invalid_scope` if the change hasn't arrived, so wait and send it again. A scope that the app lacks produces the same error.

**Moving the default workspace**, where requests with customers' own access tokens run. Make sure the operator service account is a member of the new workspace, click **Change workspace** on the **Client authentication** tab, select it and save. Pause here, because an early refresh can return tokens still tied to the earlier workspace. Afterward, refresh every customer who has a refresh token, and have the others approve again with the same scope. Archiving the earlier workspace comes last, since it revokes its customers' OAuth tokens.

**Replacing an archived operator service account**, the account that bills customers. After unlinking customers in the Console, create another service account and federation rule, and make sure it is a member of the default workspace. On **Client authentication**, click **Change** under **Operator service account**, select it, and click **Change service account**. Authenticate the back end as that account and wait a few minutes. Customers then link again with their existing user profiles, and you store the new connection IDs and OAuth tokens over the earlier ones.